**The `sandbox_egress_restricted` error on Validate External Key**

`sandbox_egress_restricted` is an error code that the Claude API's Validate External Key endpoint (`POST /v1/organizations/external_keys/{external_key_id}/validate`) can return. It comes with HTTP status 403, and the code itself is the value of `error.details.error_code` in the response body. Besides this code, the endpoint can also return the general HTTP errors that any Claude API method can return.